**My flow is: run tests, then deploy. If the test tool is async, Claude will hold off on deploying until it passes, right?**

Don't count on that. With async tools in the Claude API (available on models that support them), you answer the test call with a running result, meaning the work is still in progress, and the conversation carries on. During that window Claude can call other tools, including a risky one such as a deploy or a payment, before the check or approval has passed.

Put the gate in your own code. When a deploy call arrives, your application should look at whether the tests have finished and passed before it does anything. Approvals ahead of a payment need the same enforcement.